**After my Claude Tag removal call succeeded, requests for that channel give 404. Is that a bug, and does it mean everything's already deleted?**

The `404` is expected. Once a channel is removed from Claude Tag, requests that use its ID return that status from then on.

It doesn't mean all the deletion has finished, though. The channel's settings and Bundle attachments vanish immediately, while the remaining data covered by the removal is deleted in the background.

A different status to recognize is `400` on the removal request itself. If you get that, consult the Claude Tag channel removal rules; for other failures, use the Claude Tag API troubleshooting guidance. The API is in beta and open to Claude Enterprise organizations only.